**Calls blocked by a hook after updating Claude Code**

If calls begin to be blocked in Claude Code after an update to version 2.1.326 of November 16, 2026, one possible cause is a hook that prints a block decision every time it runs. That release widened the set of cases in which such a decision holds. The output to look for in the hook is `"decision": "block"`.